**How to put one MCP tool behind approval when customers drive the conversation (Python)**

Suppose a shop's assistant runs on Claude Managed Agents (beta) and uses an MCP server for orders. The app forwards customer chat as `user.message` events, and one tool issues refunds.

**Step 1. Recognize whose words count.** Under the `auto` policy, the server evaluates each call and treats `user.message` content as your intent. Relayed customer text gets the same weight as your own instructions, so a customer's message can lead the server to allow a call.

**Step 2. Reject the conditional-instruction shortcut.** Posting "refund only if the order shows as returned" in a `user.message` does not secure the tool. A tool result can serve as evidence that the condition holds, and a false result can get the refund allowed.

**Step 3. Get the tool's name.** MCP toolsets accept per-tool overrides in `configs`, as the agent toolset does for tools like `bash`. The `name` must be the one the MCP server reports. Here, `issue_refund` stands in for it.

**Step 4. Override the default for that tool.**

```python
agent = client.beta.agents.create(
    name="Shop Assistant",
    model="claude-opus-5-6",
    mcp_servers=[
        {"type": "url", "name": "orders", "url": "https://mcp.example.com/orders"},
    ],
    tools=[
        {
            "type": "mcp_toolset",
            "mcp_server_name": "orders",
            "default_config": {"permission_policy": {"type": "auto"}},
            "configs": [
                {"name": "issue_refund", "permission_policy": {"type": "always_ask"}},
            ],
        },
    ],
)
```

Each refund call now waits for approval, while the server's other tools stay under `auto`. Give the same `always_ask` entry to any other tool that a customer should not run unreviewed.